**Plugin updates don't run on our SSH host, but a newer plugin version showed up there anyway. We use Claude Desktop on 3P. Where did it come from?**

It probably came from the user's own device. When an SSH session begins, Claude Desktop on third-party (3P) copies the plugins that are enabled on the device over to the host. If a local Code session updated a plugin earlier, the updated version is what gets copied.

So an SSH host can receive a new plugin version even when Claude Code performs no updates there, as in SSH Code sessions before Claude Desktop 20.3155.0 (before 19.39161.0 with the Enterprise Admin Console).